**Opening a `.heapsnapshot` file in Chrome DevTools**

The `.heapsnapshot` file from Claude Code's `/heapdump` command can be examined in Chrome DevTools. When the command's printed summary says most memory is JS heap, open the file under Memory → Load and sort by retained size to see what is holding the memory. When the summary says most memory is native, the snapshot can't show it, so put the summary's leak indicators in your report instead. Don't share the snapshot file.